**Edits in claude.ai and pending scans after an API rollback**

An administrator rolls a plugin back by script while a newer version is still waiting on its content scan. That newer version is not lost, but it will not go live unless a person or script selects it. Colleagues who save the plugin in claude.ai also find the served version unchanged. That lasts until a version is chosen in claude.ai or a publish into the plugin goes through, and neither event unpins the plugin. Both outcomes follow from a successful served-version change, `POST /v1/organizations/plugins/{plugin_id}`, in the Claude Enterprise Plugins API.